**Q: I assumed that self-hosting Claude Tag's Agent Proxy keeps every password on our side. Is that true for the ones we saved in our organization's settings?**

It isn't. A credential saved in your organization's settings is stored by Anthropic, even when your sessions run behind a self-hosted Agent Proxy. A static secret, such as a bearer token, a password or an AWS secret access key, goes from Anthropic to the proxy when a request needs it.

The proxy accepts these secrets by default, and it can be set to refuse them. The alternative is a secret reference: the credential holds the id of an entry in the proxy's secrets file, Anthropic stores that reference in place of the value, and the proxy reads the secret itself.